Dmitri runs a test script without an interactive prompt. Partway through, the MCP server asks for input that the script cannot give. He steps away for a half-hour meeting, planning to reply afterwards, and returns to find the question gone.

The question was an elicitation, a request for input that comes from the server. With the MCP Inspector's mcpdo tool (v2), a non-interactive command can leave an elicitation parked. The background daemon, `mcpdod`, which keeps connections open between commands, holds that parked elicitation in memory until one of two things happens: it is answered, or it expires after 10 minutes.

Dmitri's meeting ran well past that limit. When a script of his parks an elicitation, he needs to answer within 10 minutes. An open connection keeps the daemon up, but the parked elicitation still expires.